**Can my code parse the end of Claude's thinking-block 400 message to learn which field changed?**

Read that part yourself, but don't parse it. On Claude API models with preserved thinking, such as `claude-opus-5-6`, a thinking block is valid only while the content before it stays unchanged. When the error says a block is "bound to a different conversation", the offending change sits somewhere before the first block the API names.

Where the API can tell, the message goes on to name the culprit: `system`, `tools`, the first message or block that differs, content that is missing or new, or an earlier thinking block that is missing or out of order. The wording of that sentence can change, so code shouldn't match on it.